An engineering manager at a logistics company is tired of her on-call staff being pinged for every broken data pipeline, including ones that could wait until after lunch. She wants problems caught without pulling people away from their work.

Anthropic's Carvana case study describes one way to handle this. At Carvana, the online car retailer, some teams schedule Claude Tag, an AI agent that works inside Slack, to check pipelines and feature flags every hour. On each run it identifies problems and starts the appropriate follow-up. The hourly checks catch failing pipelines and stale feature flags and begin the fixes. The reasoning given in the case study is that not every issue needs to interrupt an engineer in real time, so those checks run on a schedule.